To get one bar of a chart changed, a biochemist types long descriptions of which bar he means, then emails screenshots of the result to a collaborator. Claude Science (beta) in Claude has redesigned viewers that shorten both steps. On a computer, he can open figures, proteins, molecules, and genome tracks in them. Clicking part of a figure lets him ask about that part or change it, so he points at the bar directly.

To send the result, he opens a figure, table, or protein structure and selects **Share**, which gives him a link for the collaborator. On Team and Enterprise, an admin may need to turn on some of these features, and some aren't available to every organization.